The `control`, `action` and `status` fields, along with the actor fields, can take new values on Security posture activities in the Compliance API Activity Feed. A security information and event management (SIEM) system should therefore keep an activity even when no rule lists its `control`, `action` or `status` value; a new `action` value can record an acceptance. Automatic changes should be identified by `actor.type`, as in `actor.type != "system_actor"`, and not by the value of `actor.service`.